Shared rate limits on the Claude API tie certain models to one set of requests, input tokens, and output tokens per minute (RPM, ITPM, OTPM). The groups are Claude Opus 5.6 with Opus 5.5, Claude Sonnet 5.6 with Sonnet 5.5, Claude Fable 5.1 with Fable 5, and "Claude Opus 4.x", which pools Opus 4.8, 4.7, 4.6, and 4.5. Opus 4.5 is deprecated on the Claude API. Within a group, any limit increase or workspace rate limit is shared too.